Three teams at a logistics company each wrote a tool server, one on the JVM, one in Python and one in Node. Amara, the QA engineer, expects to need three separate test programs to chat with them.

One is enough. The Kotlin tutorial client for the Model Context Protocol (MCP) runs with any MCP server, and the server's path is given on the command line. Amara builds it with `./gradlew build` and then passes a `.jar` for the JVM server, a `.py` file for the Python server, or a `.js` file such as `build/index.js` for the Node server.

```bash
./gradlew build

java -jar build/libs/kotlin-mcp-client-0.1.0-all.jar path/to/server.jar # JVM server
java -jar build/libs/kotlin-mcp-client-0.1.0-all.jar path/to/server.py  # Python server
java -jar build/libs/kotlin-mcp-client-0.1.0-all.jar path/to/build/index.js # Node server
```

As an alternative to `java -jar`, Gradle can launch the client directly, with the server path supplied through `--args`:

```bash
./gradlew run --args="path/to/server.jar"
```